**A "Claude is off" notice despite an enabled channel**

An admin has the enable switch on for a channel or its workspace, yet mentioning `@Claude` brings back a notice saying Claude is off. If the channel is shared across more than one workspace in a Slack Enterprise Grid, and those workspaces are all connected to a single Claude organization, the local switch doesn't guarantee an answer. The Claude Tag setting to check is **Respond in all channels**, since this notice can appear while it is off.